# Troubleshooting a Claude Desktop move between computers (Claude for Government)

These entries cover exporting Claude Desktop data to a zip file and importing it on another computer.

**Symptom: the Import & export page has no Export button.**
Update Claude Desktop, then ask your administrator. The move requires version 6.6395.0 or later. On the admin side, a tenant administrator or organization owner must turn on **Export and import between computers**, found in the admin portal under **Settings > Config > Product availability**. Claude for Government uses this switch in place of the `claudeAiImport` keys set in other deployments.

**Symptom: skills, scheduled tasks, plugins, or local MCP servers did not come over.**
Each kind depends on its own admin switch as well. Skills need **Let members create skills**, scheduled tasks need **Scheduled tasks**, plugins need **Let members add their own plugins**, and local MCP servers need **Let members add their own connectors**.

**Symptom: skills, plugins, or scheduled tasks came over but are off.**
This is expected. With **Import as my own**, the option for a file you exported yourself, they arrive turned off, alongside your conversations, their files, and Claude's memory.

**Symptom: sign-ins, connectors, or added folders are missing.**
These stay behind, including folders you added to a project or task.

**Symptom: Claude ignores an imported project's instructions.**
Open the project and look for the notice that its instructions came from an import. Claude holds off until you accept them, either with **Use as is** or by editing and saving through **Review instructions**. Only Claude Desktop versions earlier than 1.25927.0 follow imported instructions immediately.